A designer at a furniture company wants a small clickable marker beside each chatbot claim about assembly instructions. The developer goes through the response looking for a URL to attach and finds none.

A Claude API citation for a document has no web address. A citation is a quote from the document plus its location, returned when the document block includes `"citations": {"enabled": True}`. The app decides what the link opens.

One option is to open the assembly instructions at the quoted sentence, using the start and end numbers to find it. For plain text, these are `start_char_index` and `end_char_index`, which count characters from 0. For a PDF, they are `start_page_number` and `end_page_number`, which count pages from 1. In both cases the end value is one past the end of the quote. `document_index` identifies which document to open when several were sent.